**Q: Just checking before I try it: with `/demand-draft` I get to read and change the letter in the conversation before any Word file gets created, right?**

Yes. In Anthropic's litigation-legal plugin, the `/demand-draft` skill instructs Claude to present the demand letter in chat as readable plain text so that you can review it and ask for edits. That back-and-forth happens before the final .docx exists. Only when you approve the text is Claude supposed to write it to disk, as `draft-v[N].docx` in the demand's folder. If you ask for a firmer paragraph or a corrected date, the revision is made in the chat version first, and the file comes after your approval.